"If I add three Python helpers and three guides to this folder, does Claude read all of it?" The question comes from a developer whose boat-rental app fills out PDF booking forms.

It does not. An Agent Skill is a directory, and Anthropic's example `pdf/` Skill shows three ways its files come into play:

```text
pdf/
  SKILL.md
  FORMS.md
  reference.md
  examples.md
  scripts/
    analyze_form.py
    fill_form.py
    validate.py
```

`SKILL.md` holds the main instructions and is loaded when the Skill is triggered. The three guides are loaded as needed: `FORMS.md` for form filling, `reference.md` as the API reference and `examples.md` for usage examples. A utility script such as `analyze_form.py` is run, not loaded. Beside it in `scripts/` sit `fill_form.py`, which fills forms, and `validate.py`, which performs validation. The boat-rental developer can arrange his own folder the same way.